**How one read-only repository and two write entries look in the Claude API**

Suppose a Claude Tag Bundle lets Claude read `acme/docs`, write to `acme/api`, and write to all repositories that Claude's GitHub App reaches in the GitHub organization `acme-labs`. The Claude API expresses those grants in this JSON:

```json
{"bundle_id": "capp_011CZkZjLP1cWxj5EtMmdgbq", "read_only_repositories": ["acme/docs"], "repositories": ["acme/api", "acme-labs/*"], "type": "bundle_repositories"}
```

The `bundle_id` field identifies the Bundle, and `type` labels the object. This body is the example 200 response of the beta Get Bundle Repositories endpoint.